**We have 14 preview environments and an HTTP-only staging box. Can they all be callbacks for one Claude OAuth app?**

No, for two reasons. A Claude Platform OAuth (beta) app can register up to 10 redirect URIs, the addresses that the browser returns to after approval, so 14 won't fit. Every redirect URI must also use HTTPS and contain no fragment (the part after `#`). HTTP is permitted only for local-development URIs on `localhost`, `127.0.0.1`, or `[::1]`, which excludes a staging host.

| URI | Allowed? |
| --- | --- |
| `https://staging.example.com/callback` | Yes |
| `http://staging.example.com/callback` | No, needs HTTPS |
| `http://127.0.0.1:8080/callback` | Yes, local development |
| `http://[::1]:8080/callback` | Yes, local development |
| `https://app.example.com/callback#done` | No, has a fragment |